# Worked example: following `minimum: 100` through a structured outputs request

A developer uses Claude's structured outputs, which shape the response to a JSON schema, to get an object with one integer field, `quantity`. The field carries the constraint `minimum: 100`. The developer uses one of the Claude SDK helpers that transform schemas, as most of them do.

**Before sending.** The constraint `minimum` is unsupported, like `maximum`, `minLength` and `maxLength`, so the helper takes it out. It then adds `{minimum: 100}` to the description of `quantity`. The enclosing object gets `additionalProperties: false`, as every object does. Had the schema contained string formats, only those on the supported list would have been kept.

**What Claude receives.** The sent schema is the simplified one, in which `quantity` is an ordinary integer and the lower bound appears in its description.

**What is retained.** Structured outputs have qualified eligibility for zero data retention (ZDR), with restrictions for Covered Models. Neither the prompt nor Claude's output is stored. Caching is limited to the JSON schema, for up to 24 hours since last use. Strict tool use (`strict: true` on tools) shares the grammar pipeline and is covered by the same terms.

**After the response.** Suppose `quantity` comes back as 40. If the helper validates responses, it checks the value in the developer's code against the original schema with all of its constraints, and 40 falls short of `minimum: 100`. If the helper does not validate responses, it doesn't perform this check.